**Q: Users of our product-manual chatbot keep asking "where does it say that?" How can Claude show where an answer came from?**

Use the Citations feature of Claude Platform. When Claude answers questions about documents you provide, Citations makes the answer point to the exact passages that support each claim. The granularity matters for your case. A reply that states a warranty length and a reset procedure makes two claims, and each one is backed by its own supporting passage rather than by a general mention of the manual. Your users can then read the cited text and compare it with what Claude told them.